`~/.cargo/registry/src/` is where the source of the `anthropic` crate, Anthropic's beta Rust SDK for the Claude API, sits once the crate is installed. Two items in that source work as references: `api.md` lists every method, and `examples/` holds complete programs. Other topics, timeouts among them, are covered online at `https://platform.claude.com/docs/en/cli-sdks-libraries/sdks/rust.md`.